`IZoomVideoSDKSession` is the session object of the Zoom Video SDK for Windows, returned by `getSessionInfo()`. According to the partner-built Zoom plugin in anthropics/knowledge-work-plugins, it provides `getSessionName()`, `getSessionID()`, `getSessionHost()`, `getMyself()` for the local `IZoomVideoSDKUser*`, and `getRemoteUsers()` for a vector of other participants. Remote users have the same methods as the local one, among them `getUserID()`, `getUserName()`, `isHost()`, `isManager()`, `getVideoStatus()`, `getAudioStatus()`, `getShareActionList()` and `getRemoteCameraControlHelper()`.

```cpp
sdk->getSessionInfo()->getMyself()
```